Priya runs IT for a design agency and wants to match the workspaces where Claude Tag is set up against the list she keeps of the company's Slack workspaces, which uses Slack's own identifiers.

The Anthropic Terraform provider, which is in public beta, gives her that value through the `anthropic_beta_claude_tag_slack_workspaces` data source. Each entry in `items` has a read-only `slack` attribute, and inside it is `workspace_id`, a String. This is Slack's identifier for the workspace. It starts with `T`, in the form `T0123ABCD`.

```hcl
data "anthropic_beta_claude_tag_slack_workspaces" "all" {}

output "slack_ids" {
  value = [for w in data.anthropic_beta_claude_tag_slack_workspaces.all.items : w.slack.workspace_id]
}
```

She should not match on the item's `id`, which starts with `slws_` and is a different identifier.